`message.RawJSON()` and `message.JSON.ID.Raw()` differ in scope. In the Anthropic Go SDK for the Claude API, the first returns the entire response as a raw JSON string. The second returns only the raw JSON of `ID`, a property that the struct defines; `Raw()` works the same way on the `JSON` entry of another defined property.

```go
// message is a response struct, such as the result of client.Messages.New()
whole := message.RawJSON()
id := message.JSON.ID.Raw()
```